All published versions of a Claude skill are lost in two situations when Terraform manages the skill: when the resource is destroyed, and when the resource is replaced. Replacement is triggered, for example, by changing the `name` in `SKILL.md` together with its directory, or by changing `display_name`. This warning belongs to `anthropic_beta_skill`, the beta skill resource of the Anthropic Terraform provider.